**I want to log permission outcomes for every tool my Claude Managed Agents session touches. Which event types do I filter for?**

Filter for three: `agent.tool_use`, `agent.mcp_tool_use` and `agent.custom_tool_use`. These events report the outcome of the permission check in `evaluated_permission`, as `"allow"`, `"ask"` or `"deny"`. The field appears whichever permission policy is in force, so tools on `always_allow` or `always_ask` report it just as tools on `auto` do. One exception affects your logger: some `agent.custom_tool_use` events lack the field. Read it in a way that survives its absence, as in this Python snippet for an event parsed into a dict:

```python
TOOL_EVENTS = {"agent.tool_use", "agent.mcp_tool_use", "agent.custom_tool_use"}

if event["type"] in TOOL_EVENTS:
    print(event["type"], event.get("evaluated_permission"))
```